The `() => bundle` replacer is the function form of the second argument to `String.replace`, and Anthropic's `build-mcp-app` skill calls it important when inserting the minified ext-apps bundle (`@modelcontextprotocol/ext-apps/app-with-deps`) into MCP-app widget HTML. A bare string is the wrong choice there, because `String.replace` interprets `$…` sequences in a string replacement and the minified bundle is full of them.

```ts
const widgetHtml = readFileSync("./widgets/widget.html", "utf8")
  .replace("/*__EXT_APPS_BUNDLE__*/", () => bundle);
```